Code Modernization, a Claude Code plugin in the `claude-plugins-official` marketplace, rounds the larger values in its usage telemetry. Any count of 100 or more is reduced to two significant figures, so 17,727 is sent as 18,000. The result is a number that shows roughly how big a system is without showing exactly which system it came from.